To see how a credit token redemption turned out after retrying a refused Claude API request, an application reads `usage.fallback_credit`. Exactly one beta supplies that outcome object, together with the object form: `fallback-credit-2026-07-01`. If only the token fields on the refusal are needed, any of the four fallback betas will do, including the older `fallback-credit-2026-06-01` and the two server-side ones, `server-side-fallback-2026-06-01` and `server-side-fallback-2026-07-01`.